A sourcer at an engineering consultancy contacts dozens of potential hires each week. Before writing to a promising bridge designer, he wants to know which tools in his Claude recruiting add-on relate to candidates and outreach. The Metaview plugin for Claude, whose marketplace listing says that users can source candidates and start outreach, includes five sequence tools, each with "sequence" in its name:

```
list_sequences
manage_sequence
list_sequence_candidates
manage_candidate_sequence
find_candidate_in_sequences
```

Three of those five names also mention candidates. The plugin lists one more tool directly after them:

```
list_send_on_behalf_permissions
```

Together these six close out the 16 tools shown on Metaview's page in the Claude marketplace on claude.com, where the plugin is added through the "Add to Claude" link.